Fatima has just saved the Snowflake token and host for her nonprofit's donor-analytics team. Before announcing that staff can bring warehouse questions to Claude, she wants a quick sign that the setup took effect, without having to think up a test query.

Claude Tag can be checked by asking Claude directly. In a channel where the Snowflake connector is on, Fatima starts a new thread and sends:

```text
@Claude what can you access from this channel?
```

Snowflake appears in the list that Claude returns once the connector is live. She uses a new thread because new threads pick up the connector on their own, whereas in an existing thread Claude has to be asked to use the service by name.